**How `remote.defaultEnvironmentId` is written**

`remote.defaultEnvironmentId`, the Claude Code setting for the default cloud environment of CLI-created cloud sessions, appears in `settings.json` as a `defaultEnvironmentId` key nested inside a `remote` object. This example picks an Anthropic-hosted environment:

```json
{
  "remote": {
    "defaultEnvironmentId": "env_0123abcd"
  }
}
```

Claude Code also writes the key itself. When you pick an environment with the `/remote-env` command, the choice is saved under this key in your user settings, `~/.claude/settings.json`.